# Questions about the Claude Code `/model` picker

**Why do my picker rows show no prices?**
Prices appear only when Claude Code talks to the Anthropic API, either directly or through an LLM gateway that proxies it. On third-party providers such as Amazon Bedrock, and on the Claude apps gateway, the provider or gateway decides what you pay, so the rows carry no price.

**Does the displayed price influence anything?**
It is only a label. It shows the price of the model that the row selects, and it changes neither that selection nor what your provider bills.

**I once saw Anthropic prices on Claude Platform on AWS. Was that real?**
Before v2.1.206, Claude Platform on AWS and gateway sessions did show Anthropic list prices. In those versions a row could also display the price of a model other than the one it selected.

**What does "Requires usage credits" on the Fable row mean?**
For your plan and seat tier, Fable usage bills to usage credits instead of drawing on the plan's included limits.

**Why does the Default row name a model I picked earlier?**
On an Enterprise plan, Claude Code v2.1.280 or later records a default saved with `/model` on your claude.ai account. If your admin hasn't set an organization default model, Default can resolve to that recorded model and show its name. When model restrictions exclude it, or it isn't available to your account, Default behaves as if no record existed.

**A colleague says `d` saves the default. Is that right?**
That was true in v2.1.144 through v2.1.152, when `/model` applied to the current session only. Now `Enter` saves the default.